**When does the built-in Auto mode safety check end?**

*Someone on my team says the fallback check behind Auto mode in Claude Desktop on 3P is being retired. Is there a date, and does it hit only some organizations?*

The date is February 16, 2027, at 10 AM Pacific Time (18:00 UTC), and it applies to all organizations.

Here is what is ending. Auto mode relies on a safety check that reviews Claude's actions and blocks risky ones, and sessions ask the model provider to do that review. Claude Code, which runs Claude Desktop's sessions, has its own built-in safety check that reviews actions when the provider doesn't. That built-in check is the piece that ends. Sessions that get the provider's review keep working as they did before.